An instructor teaching language migration wants an example in which a careful line-by-line translation still failed to behave like the original.

The run1-toml example in Anthropic's code-migration-kit-with-claude-code supplies one, from the TypeScript port of toml 0.10.2's `encoder.py`. In Python, `_dump_str('\x01')` raises IndexError. The difference report had ruled that this control-character bug should be reproduced exactly, and it noted that Translation A, the rulebook-guided version, failed to do so anyway. A neither corrupted the string identically nor crashed. It silently returned `"01xundefined"`, because the out-of-bounds access `parts[1]` yields `undefined` in JavaScript, and that value was concatenated into the output.

Translation B, the scratch baseline, returned valid output but intentionally diverged from the Python baseline. The row for leading control characters was therefore ruled "both wrong": A should have thrown where Python throws, and B departed from parity.